**Error codes of Create Skill**

The Claude API's beta Create Skill endpoint (`POST /v1/skills`) has six specific error codes, each delivered as the value of `error.details.error_code` in the response body.

| Code | HTTP status |
|---|---|
| `claude_code_key_creator_not_member` | 400 |
| `cmek_key_disabled` | 400 |
| `cmek_key_network_blocked` | 400 |
| `organization_on_hold` | 400 |
| `storage_quota_exceeded` | 400 |
| `cmek_context_unavailable` | 503 |

Besides these, the endpoint can return the general HTTP errors that any method of the Claude API can return.